`re.IGNORECASE` makes a local Python test behave like the regex variant of the Claude API's tool search tool, where matching is case-insensitive and casing can't explain a missed tool:

```python
import re; re.search(r"your_pattern", "tool_name", re.IGNORECASE)
```

Debugging begins with the four searched fields: tool name, description, argument names and argument descriptions. Models that support tool search, such as `claude-opus-4-8`, use broad patterns like `".*weather.*"` instead of exact matches, so common keywords in a tool's description improve its chance of being discovered.